# Design note: where a scheduled Cowork briefing runs

**Goal.** A manager wants a cross-tool briefing waiting each morning, including on days when the laptop stays closed and the briefing is read on a phone.

**Product.** Cowork, a workspace in Claude, handles this. Its home is the Claude Desktop app, and remote sessions make Cowork sessions available on web and mobile too. Remote sessions are subject to plan availability, so confirming them for the manager's plan is a precondition of this design.

**Execution.** Scheduled briefings in Cowork run remotely by default. A remote session executes on Anthropic's servers, which has two consequences for this use. The briefing is ready even though the laptop is closed, and it follows the manager across desktop, web and mobile.

**Setup required.** There are two ways in: download Claude Desktop, or go to Claude.ai with remote sessions. Either way, the manager starts a Cowork session. Connectors, which give Cowork access to outside tools, are then added for Slack, Notion and any other tool whose content belongs in the briefing. For dashboard access, the manager installs Claude in Chrome and adds it as a connector as well.

**Outcome.** With the session, the tool connectors and Claude in Chrome configured, the scheduled briefing can be opened from the desktop app, the web or a mobile device.